**I run analytics for a small site. Is Automations.app's Microsoft Clarity Skills plugin for Claude only about heatmaps?**

No, heatmaps are just one of its subjects. According to its Claude marketplace listing, the 14 skills in Microsoft Clarity Skills - Automations.app do cover aggregate click and scroll heatmaps, but they also cover session-review planning, segmentation, and rage and dead clicks. Further topics are mobile UX (user experience), accessibility and privacy. On the measurement side, the plugin lists CRO (conversion optimization), GA4 comparison, funnel diagnosis, experiments and reporting.